**Retrieving a file that a Skill produced**

After a Claude Skill generates a document, the developer receives a `file_id` attribute and uses it to fetch the file through the Files API. Calling `client.files.content(file_id)` is a mistake here, according to the CLAUDE.md of the Skills cookbook in anthropics/claude-cookbooks. For details about the file, that guide points to `client.files.retrieve_metadata(file_id)`. For the file itself, `client.beta.files` continues to function, and the generally available call in Anthropic SDK 2.x is `client.files.download(file_id)`.